A company that generates equipment manuals needs single responses of around 200,000 tokens. It uses Claude Fable 5, whose max output is 128K tokens on the synchronous Messages API, and currently stitches each manual together from several calls.

A higher ceiling exists in beta on the Message Batches API. Sending the `output-300k-2026-03-24` beta header allows up to 300k output tokens on these models: Claude Opus 5.5, Claude Opus 5, Claude Sonnet 5.5, Claude Sonnet 5, Claude Haiku 5.5, Claude Opus 4.8, Claude Opus 4.7, Claude Opus 4.6 and Claude Sonnet 4.6.

Claude Fable 5 is not on that list. To get a manual in one response, the developer needs three things together: one of the nine listed models, submission through the Message Batches API, and the `output-300k-2026-03-24` header.